**The Life of a Screen Share in the Zoom Video SDK for Windows: A Timeline**

The Zoom plugin in the GitHub repository anthropics/knowledge-work-plugins includes a video-sdk skill with a guide to screen share subscription on Windows. The guide follows a share from start to end through one callback, `onUserShareStatusChanged`, which fires each time the share's status changes. The status comes from `getShareStatus()` on the share action, the `IZoomVideoSDKShareAction*` object that represents one specific share stream.

1. **A user starts sharing.** The callback reports `ZoomVideoSDKShareStatus_Start`, meaning a new share has started. The app subscribes to the share canvas, and the share becomes active and visible.
2. **The user pauses.** The status is `ZoomVideoSDKShareStatus_Pause`, a temporary pause. Showing a "paused" UI at this point is optional.
3. **The user resumes.** `ZoomVideoSDKShareStatus_Resume` signals that a paused share has resumed, and the app re-subscribes if needed.
4. **The user stops.** `ZoomVideoSDKShareStatus_Stop` means the share has ended. The app unsubscribes from the canvas, clears the share window and removes the share from its tracking.

Steps 2 and 3 are a side branch: a share can run from Start to Stop without pausing. The guide still advises handling all four statuses, and it ties one common bug to step 3. When a share doesn't update, the listed cause is an app that does not handle Resume, and the listed solution is to subscribe on both Start and Resume. The guide's Canvas API example does this by letting the two cases share a branch:

```cpp
case ZoomVideoSDKShareStatus_Start:
case ZoomVideoSDKShareStatus_Resume:
    SubscribeToShare(pShareAction, userName);
    break;
```

Here `SubscribeToShare` is the example's own helper method, which takes the share action and the sharing user's name.